The Messages and Email feature in Claude for Android creates new content only. Claude drafts a text or an email, but it does not read the messages or emails already on the device. No permissions are required, because the draft is passed along through Android's sharing system. The user taps the message card, reviews the pre-filled content in the messaging or email app, and sends it as usual.